# Pairing session: two engineers prepare an added Docker Compose host for an MCP tunnel

Priya and Tomas are adding a host to a Claude Enterprise MCP tunnel. The tunnel's first host, the one set up first, is already serving.

**Tomas:** What goes in `.env`?

**Priya:** Four values, all taken from the first host's file: `TUNNEL_ID`, `TUNNEL_DOMAIN`, `PROXY_IMAGE` for the `tunnel-gateway` image and `TUNNEL_CLIENT_IMAGE` for the `tunnel-client` image, both by digest. Before you create the directory, does this machine already run a tunnel stack out of `mcp-tunnel`?

**Tomas:** No. Why?

**Priya:** Reusing the name would replace that stack's containers and could overwrite its files. We'd need another install name. Now create `data`:

```bash
sudo install -d -m 0700 -o 65532 -g 65532 data
```

**Tomas:** Shall I copy the first host's whole directory?

**Priya:** Only `docker-compose.yaml`, `config/`, `data/tls.crt` and `data/tls.key`. Set the TLS pair to owner `65532` and mode `0600`, then delete whatever copy you used for the transfer.

**Tomas:** And the connect token?

**Priya:** This host gets its own. An Owner or Primary Owner provides one named for the host, and we store it like this:

```bash
(
  sudo -v && printf 'Connect token: ' && read -rs TOKEN; echo
  [ -n "$TOKEN" ] && printf %s "$TOKEN" |
    sudo install -m 0400 -o 65532 -g 65532 /dev/stdin data/connect-token &&
    sudo ls -l data/connect-token
)
```

**Tomas:** The listing shows the current time and a size above zero. Are we finished after `docker compose up -d`?

**Priya:** Not quite. Check the connection, then keep making test tool calls until the `mcp-proxy` log on this host shows `request completed` with status `200` or `202`.